A notice above Claude's message box saying it has saved something on a sensitive topic appears each time that happens, giving you a chance to review it or change your settings. Decline it, or later disable the setting behind it, and any sensitive items already in memory are removed. Older versions of Claude for iOS and Android never display this notice, and on them the sensitive item simply isn't stored. All of this follows from enabling "Include sensitive topics in memory", which covers only what comes up after you turn it on.